Hannah, an automation engineer, installed a Claude Code add-on that ships a small helper program. Claude's Bash commands run it by name, but a sandboxed PowerShell command doesn't have the helper's folder on its search path.

The difference comes from how Claude Code treats a plugin's `bin/` directory. For each enabled plugin, Claude Code adds `bin/` to the `PATH` of the Bash tool's shell, so Claude's Bash commands can run any executable there. A command that Claude runs with the PowerShell tool gets those directories on its `PATH` when it runs outside the sandbox, and doesn't get them when it runs inside the sandbox.

Since Claude's Bash commands can reach everything in `bin/`, Hannah should read every file in that directory when she reviews a plugin. A Bash command that runs one of those executables is a tool call, so her permission rules apply to it.